**Q: Archived sessions are kept permanently, aren't they? I'm looking for a Claude conversation from two months back in VS Code.**

They aren't permanent. Claude Code deletes sessions after 30 days by default, and archived sessions are included. A two-month-old conversation that's missing from the VS Code extension's Session history and sessions list may be gone.

Before concluding that, check the usual places. Turn off any filters and expand **Archived sessions** at the bottom of either list. Open the folder where you started the conversation, because the lists only show sessions for the open folder. Look in the **Cloud** tab if you began the session on claude.ai.